**Q: I noticed a response header from the Claude API describing why a thinking block mismatched. It's really handy! Can I build our alerting on it?**

Log it, but don't build on it. The header is `anthropic-thinking-prefix-mismatch`, and it comes on some responses that report a dropped thinking block, or on a 400 when `prefix_mismatch_behavior` is `"error"`. It relates to preserved thinking, the check that binds thinking blocks to their earlier conversation on models such as Claude Fable 5.1.

Two of its fields are useful hints: `pattern` describes the shape of the edit, and `changed_validated` gives the first changed path in the request. Anthropic has not published this header, and it may change or stop without notice. The contractual report is the `input_transformations` body field, under the beta header `thinking-binding-controls-2026-08-01`.